Before migrating to Claude Sonnet 5.6, a developer may want to see what will break without having any code changed. Claude can do that review. The request states the model ID `claude-sonnet-5-6`, asks for a list of breakages, and ends with an instruction against editing. It is issued through the `/claude-api` command:

```text
/claude-api list what breaks moving to claude-sonnet-5-6. Don’t edit code.
```